**Validation, execution and cleanup commands in the deployment example**

The validation, execution and cleanup commands follow the initialize step in the deployment workflow example of advanced-workflows.md, a reference in the plugin-dev plugin's command-development skill for Claude Code. Validation has `allowed-tools: Read, Bash` and updates the state to 'validated'. Execution has `allowed-tools: Read, Bash, Write` and updates it to 'completed'. Both load the shared state through an `@` file reference:

```markdown
Reading state: @.claude/deployment-state.local.md
```

Cleanup has `allowed-tools: Bash` and closes the workflow with `rm .claude/deployment-state.local.md`.